A podcast network is moving its bulk show-notes generator from one Claude model to another to compare results. The developer wants to know whether the routine that picks out declined items and resends them covers the models on her shortlist.

Anthropic's pattern for retrying refused requests in Claude Message Batches finds results with type `succeeded` and stop reason `refusal` and sends them to another model. Its supported models are:

- `claude-fable-5-2`, `claude-fable-5-1`, `claude-fable-5`
- `claude-mythos-5-2`, `claude-mythos-5-1`, `claude-mythos-5`
- `claude-opus-5-6`, `claude-opus-5-5`, `claude-opus-5`
- `claude-sonnet-5-6`, `claude-sonnet-5-5`
- `claude-haiku-5-5`

If she switches from `claude-sonnet-5-5` to `claude-haiku-5-5` or `claude-opus-5-6`, the pattern still applies. Anthropic's Python example names `claude-opus-4-8` as the model that receives the retries, and the settings in each retry must fit whichever model she picks.